A developer named Tomasz maintains a language school's student portal. When a lesson's video call begins, he wants the portal's own interface to disappear and the background to go black.

His portal uses the Zoom Meeting SDK's Client View, the full-page Zoom interface loaded through the `ZoomMtg` object. The Zoom plugin's `build-zoom-meeting-sdk-app` skill gives a two-part pattern. First, mark the page inside the success callback of `ZoomMtg.init`:

```javascript
// In ZoomMtg.init success callback:
document.documentElement.classList.add('meeting-active');
document.body.classList.add('meeting-active');
```

Then add CSS that reacts to the class:

```css
body.meeting-active .your-app { display: none !important; }
body.meeting-active { background: #000 !important; }
```

Here `.your-app` stands for the element wrapping Tomasz's portal. The first rule removes it from view, and the second paints the body black. The step is needed because Client View takes over the full page.